The request option `option.WithQuery()` belongs to the `option` package of the Anthropic Go SDK and sends an undocumented parameter in the URL query string of a Claude API request. Request options follow the functional options pattern and can be supplied to the client or to an individual request. For an undocumented value that goes in a JSON body, the matching option is `option.WithJSONSet()`.